**Forcing a delivery mode for one MCP event subscription**

Sometimes a caller wants a specific way of receiving events instead of the SDK's own pick among webhook, push and poll. In the illustrative, non-normative Python client shown in MCP SEP-3415 (the Events extension, created 2026-10-05), the choice can be forced per subscription. A forced webhook fails when the server lacks support or `WebhookConfig` is missing from the client, and a forced push fails when the server does not offer it. The override is the `delivery` argument:

```python
sub = await client.subscribe("incident.created", arguments={...}, delivery="webhook")
```